A research librarian, Odette, is helping design an assistant that keeps a catalogue search open while it looks something up elsewhere. She asks the developer how a second page gets opened through the Claude beta Messages API, and how the program can refer to it later.

The `browser` toolset has a tool called `new_tab`. It opens a new tab that is empty, and it returns that tab's tab_id, the identifier by which browser tools name a tab. Its input type is `BetaBrowserNewTabInput`, and the call appears as a `BetaBrowserNewTabToolUseBlock` with `name: "new_tab"` and `toolset_name: "browser"`.

The returned tab_id is useful afterward. It can be given as `tab_id` to `read_console` to read that tab's console output, or to `close_tab` once Odette's lookup is finished.